The director of a law school's free legal services program looks at a growing list of people waiting to be seen and asks where her students' hours are going. The client-intake skill of the legal-clinic plugin, in Anthropic's anthropics/claude-for-legal repository, names intake as one of the biggest bottlenecks in clinics. By its account, a student might spend 45 minutes interviewing, another hour writing it up, and more time spotting the issues, while the waitlist grows.

Run as `/legal-clinic:client-intake`, the skill takes on four pieces of that work: it structures the conversation, produces the write-up, spots issues across practice areas, and flags conflicts. Its stated aim is that "the student's time goes to analysis, not transcription." The decision to take a case remains with the student and professor.